Async tools, the Claude Messages API feature for delivering a slow tool's result later, add one entry to the `tools` array: the wait tool, which Claude calls when only a pending result is left. The custom tool is declared exactly as it would be for ordinary use, and the feature needs no beta header of its own.

```json
"tools": [
  {
    "name": "run_tests",
    "description": "Run the test suite of one package. A run takes minutes.",
    "input_schema": { "type": "object", "properties": { "package": { "type": "string" } }, "required": ["package"] }
  },
  { "type": "wait_20261101", "name": "wait" }
]
```